`/ip-legal:fto-triage` is the skill in Anthropic's claude-for-legal ip-legal plugin that looks for patents that might block a product, process or feature. It does not handle trade-secret analysis or trademark analysis. Users who bring either kind of question are directed to a different skill in the same plugin, to be run with the right mode:

```
/ip-legal:infringement-triage
```